A developer of a gardening-advice app has a reply from Claude that broke off after two paragraphs. His workaround resends the question and overwrites what the user was reading with a brand-new answer.

An interrupted stream from the Claude Messages API can be resumed instead, by sending Claude the saved text and asking it to continue. There are four steps:

1. Keep the text that arrived before the interruption.
2. Send a new request with two user messages. The first holds the user's original question. The second holds the saved text and asks Claude to continue.
3. Stream the rest of the reply.
4. Join the saved text and the resumed text into a single reply.

Step four needs care. If the break fell between two words, the texts need a space, while a break inside a word must be joined without one.